**Catching the evidence while Helm waits**

An operator who looks for the cause only after `helm upgrade` has returned may find nothing to read. On Kubernetes, self-hosted Claude Managed Agents can lose the record of its database schema change once the Job running it quits retrying. That record is the migration log, and the time to open it in an upgrade or rollback is while Helm is waiting. To get another look after a failed upgrade, run `helm upgrade` once more and read the log before Helm finishes.